**The outdoor advertising company in Anthropic's Asana case study used Asana AI for handling creative requests, right?**

That's right. Anthropic's customer story on Asana describes an unnamed leading outdoor advertising company that was exploring AI to transform its creative request process. With Asana AI, the Claude-powered offering in Asana's work management platform, the company was able to triage requests, deliver tailored recommendations on ad designs, and streamline its ad creation process. The story says this means more time for the company's teams to focus on being creative. The wording is "exploring," so the story presents the effort as under way.